**Setting up Microsoft Foundry for Claude for Outlook with no gateway in between. What do I call the deployment?**

Keep the default name. On a Foundry direct connection, where the add-in calls your Microsoft Foundry resource itself, Claude for Outlook needs a supported model deployed under its default deployment name. That name is one of these:

* `claude-opus-4-7`
* `claude-opus-4-8`
* `claude-opus-5`
* `claude-opus-5-5`
* `claude-sonnet-5`
* `claude-sonnet-5-5`

Outlook ignores a deployment under any other name. A successful connection doesn't prove that Outlook will work, because a model that Outlook doesn't support, such as Claude Sonnet 4.6, is enough for the add-in to connect.